**A team declared finished with tasks still open**

Unfinished tasks can remain even after a multi-session run in Claude Code has been declared done. The cause is a premature decision by the coordinating session, and the remedy is an instruction from you to continue working. That coordinating session is called the lead, and the sessions it directs are teammates. Together they form an agent team, an experimental Claude Code feature that you turn on with `CLAUDE_CODE_EXPERIMENTAL_AGENT_TEAMS=1`.